A veterinary chain logs every problem from its agent's bulk appointment-note summaries into a database table whose job-ID column is required. Now and then an insert is rejected because the ID is empty, and the problem goes unrecorded.

The empty value is legitimate. In Claude Managed Agents (beta), bulk work of this kind is a dynamic workflow run, and the `workflow_run.error` event serves two purposes. It can report an error in a run that exists, in which case `workflow_run_id` names that run. It can also report a start that the server refused, and then `workflow_run_id` is `null` since no run was created.

The column should accept nulls, or the handler should branch first. In Python, on the parsed payload:

```python
def on_workflow_run_error(event):
    run_id = event["workflow_run_id"]
    if run_id is None:
        print("No run created:", event["error"]["type"])
    else:
        print("Error in run", run_id, event["error"]["type"])
```